**Q: Odd one: when I join a Zoom Video SDK web session that's already under way, the people who had their cameras on before I arrived don't show up. What am I missing?**

In the Zoom Video SDK for Web, existing participants' videos don't render automatically when you join mid-session. The Zoom plugin's video-sdk/web skill, in Anthropic's knowledge-work-plugins repository, renders them by hand after the join. It waits 500 ms, loops over `client.getAllUser()`, and attaches video for every user whose `bVideoOn` is true, skipping your own ID from `client.getCurrentUserInfo().userId`.

```javascript
const renderExistingVideos = async () => {
  await new Promise(resolve => setTimeout(resolve, 500));

  const users = client.getAllUser();
  const currentUserId = client.getCurrentUserInfo().userId;

  for (const user of users) {
    if (user.bVideoOn && user.userId !== currentUserId) {
      const element = await stream.attachVideo(user.userId, VideoQuality.Video_360P);
      document.getElementById(`video-${user.userId}`).appendChild(element);
    }
  }
};
```